**Checking mounted resources and per-thread activity for a session**

A developer debugging a session may ask which resources were mounted or what each thread did. In the Claude Console, as of August 19, 2026, both answers were in the Inspector panel, along with per-tool statistics, raw events, and session details and cost. That panel arrived with the redesigned session viewer, which also introduced a timeline minimap and grouped the transcript by model request.